**Surely environment variables in my own shell can't affect the server container? I'm about to upgrade self-hosted Claude Managed Agents on Docker Compose and have `ANTHROPIC_AUTH_TOKEN` exported.**

They can. Docker Compose passes the values of `ANTHROPIC_BASE_URL`, `ANTHROPIC_API_KEY`, and `ANTHROPIC_AUTH_TOKEN` from your terminal to the self-hosted server, and the server then uses them for model calls. Clear all three in the terminal where you run Compose commands for the upgrade:

```bash
unset ANTHROPIC_BASE_URL ANTHROPIC_API_KEY ANTHROPIC_AUTH_TOKEN
```

Do that as part of setting up the terminal, before you run Compose commands in it. For checking on sessions with `ant beta:sessions list --status running`, use a second terminal that points to your server.